**The recorded run in the single-agent-loop-kit support desk example**

Anthropic's GitHub repository `anthropics/single-agent-loop-kit` includes a small multi-agent system to practise on: the support desk of Tamberwick Home, a made-up retailer, built as a router plus six subagents. In `examples/support-desk/example-run/` the repository keeps a real run of the example's runbook, covering a baseline and the first fold, in which the returns subagent was folded into the main agent. The records exist so that a user can see what the kit's output looks like before spending anything. They are meant to be read after one's own audit and not before, because the plan stored there gives away the verdicts.

The run took place on 2026-10-08 with `KIT_MODEL=claude-opus-5`. Each variant was run twice (two reps), and there were no harness errors. Claude Code carried out the work from the runbook prompt, and it saw neither `ANSWER-KEY.md`, which lists the verdict each subagent was built to deserve, nor `single_loop/`, which holds the same agent as a single loop.

Scoring used the twelve tasks that the eval had at the time, t01 to t12. The eval has since grown to nineteen tasks. Tasks t13 to t19 came afterwards and played no part in this run.

The records were edited in two ways after the run. The fictional retailer had a different name then, and it was replaced with Tamberwick Home throughout, including inside the results, the traces and the diff. The measured results, and the findings drawn from them, were taken out of the write-up and out of `plan/PLAN.md`. According to the run's README, nothing else in the records was changed and nothing was rerun.